**`claude-sonnet-5-5` in the parallel tools recipe**

`claude-sonnet-5-5` was the model in the recorded run of the Claude Cookbook recipe on parallel tool calls, published March 5, 2025. Asked "What's the weather and time in San Francisco?" through the Claude API, it called `get_weather` and `get_time` in parallel in one turn. The outcome was identical after a batch tool, a meta-tool for wrapping several calls, was added to the request. Both times the Python notebook printed:

```
Tool: get_weather({'location': 'San Francisco, CA'})
Tool: get_time({'location': 'San Francisco, CA'})
```